The `ANTHROPIC_AWS_WORKSPACE_ID` environment variable and the AWS default region/credential chain are the inputs that the Anthropic Java SDK reads when it configures Claude Platform on AWS from the environment. `AwsBackend.fromEnv()` does that reading, and `AwsBackend.builder()` is the alternative way to create the backend. This beta integration is distinct from Amazon Bedrock, which has its own artifact and backend classes. The backend goes to `.backend()` on `AnthropicOkHttpClient.builder()`, and its dependency is `com.anthropic:anthropic-java-aws`:

```kotlin
implementation("com.anthropic:anthropic-java:3.27.0")
implementation("com.anthropic:anthropic-java-aws:3.27.0")
```